Pagespool's Color Palette Generator plugin for Claude returns more than a list of colors. According to its marketplace listing, Claude explains what each color in the palette is for. It also shows the colors, together with their hex codes, in a setting: on a house, in a room, on a website, on a brand sheet or on a wedding invitation.